A graduate researcher helping with a hypertension trial protocol notices that the heart rhythm recordings will be read by software, and she doubts that hiding group assignment matters for those readings. She asks whether she can simply skip the topic.

She cannot skip it under the NIH-FDA clinical trial protocol template, which Anthropic's anthropics/healthcare repository carries as an asset of the clinical-trial-protocol skill. Section 6.3 says that if blinding is considered unnecessary to reduce bias for some or all observations, this should be explained. The template gives two examples: a random-zero sphygmomanometer (a blood pressure instrument) eliminates possible observer bias in reading blood pressure, and Holter tapes are often read by automated systems that are presumably immune to observer bias. A different case is blinding that is desirable but not feasible, and there the protocol should discuss the reasons and implications.